**Q: What's this `container` on my PTC responses, and do I need to send it back?**

It is the code execution container in which Claude's code runs under programmatic tool calling (PTC). In the Claude Cookbook's Python tutorial of November 24, 2025, the response gave its ID in `response.container.id` (for example `container_011CVSAwq5J4vNPi3A4P2Rwh`) and its expiry time in `response.container.expires_at`. A stateful multi-turn workflow passes the ID back on later requests; a single-turn workflow doesn't need to.

```python
response = client.beta.messages.create(
    **request_params,  # model, max_tokens, tools, messages
    betas=["advanced-tool-use-2025-11-20"],
    extra_body={"container": container_id} if container_id else None,
)
if hasattr(response, "container") and response.container:
    container_id = response.container.id
```

Start with `container_id = None`. If the container expires before your workflow finishes, you must restart the workflow.